**Q: I've just moved into retail strategy and I'm still learning the landscape. What does Anthropic say is putting retail leaders under so much strain?**

Anthropic's Enterprise AI Transformation Guide for Retail describes the pressure on retail leaders as intense and names three causes. One is financial: margins that the guide calls "razor-thin." Another comes from other companies, with Amazon and digital-native brands elevating customer experience expectations. The last comes from shoppers themselves, who demand instant gratification with personalized service. The guide follows this account with a structured approach to adopting AI, in which a retailer lays a foundation of stakeholder alignment and governance, launches strategic pilots designed for quick, impactful wins, and scales what works while building organizational capability.